Signatures have checked out for an update at a marine parts supplier, where Claude looks up stock through a Kubernetes deployment. One doubt remains: an override in the configuration might still point at an older container.

Preparing the Helm upgrade of an MCP tunnel in Claude Enterprise includes a render that exposes this. From the directory that holds `values.yaml`, run the command with the chart version and digest that passed verification:

```bash
helm template mcp-tunnel \
  oci://us-docker.pkg.dev/anthropic-public-registry/charts/tunnel:<chart-version>@<chart-digest> \
  -n mcp-tunnel \
  -f values.yaml > rendered.yaml
```

An install with another name uses it in place of `mcp-tunnel`. Then read each `image` in `rendered.yaml`. Continue only if every one has a digest that you verified or built for this release. Also confirm that the named install isn't a research preview install of chart 2, which chart 3 must not be deployed over.